**Worst case, what can fast mode cost per token on Claude? We feed Claude Fable 5.2 entire repositories, often 400k tokens at once.**

Claude Fable 5.2 sits at the top of Anthropic's fast mode price list, together with Claude Mythos 5.2: $16 per million input tokens and $80 per million output tokens. Fast mode is the premium option for up to 2.5x higher output tokens per second. Repository size doesn't change the rate, since every listed fast mode price holds across the full context window, including requests over 200k input tokens. Your 400k-token prompt would cost $6.40 in input at that rate. Prompt caching multipliers and the 1.1x multiplier for US-only inference are applied on top when you use those features.